The owner of a yoga studio wants to write to members who have drifted away and asks Claude for a message to bring them back. She has not said anything about discounts.

The review-reputation skill in Anthropic's Small Business plugin tells Claude to ask what is on the table before drafting a win-back message: an offer, a plain note, or a call from the owner. Claude then drafts only inside that answer. The skill's gotchas file shows the mistake with the line "Hi Dana — we've missed you. Here's 20% off your next service," and comments that nobody agreed to 20%. A promised discount is a commitment the owner has to honor once it lands. Drafting it before asking turns a churn problem (losing customers) into a margin problem, and the owner finds out when the customer redeems it.